Scaling a successful retail AI pilot rests on systematically documented lessons, according to Anthropic. Those lessons come from the numbers and also from qualitative findings: benefits users did not expect, friction in practice, and workarounds invented when the technology did not fit a workflow. Technical questions concern reliability, integration, data quality surprises and infrastructure needs, while adoption questions concern why certain teams resisted and others embraced the tools. Anthropic's Enterprise AI Transformation Guide for Retail gathers this work into a pilot post-mortem, held after each pilot ends.